A marina's berth-booking site lets logged-in boat owners connect a Claude account by submitting a form. The handler answers with a 307 redirect, and the site's security header says forms may submit only to the marina's own domain.

Both settings need to change for Sign in with Claude (beta). The `POST` form that starts linking must redirect with status 302 or 303, because a 307 sends the form's contents on, and this form holds the account's ID. The header is a Content Security Policy, and when it has a `form-action` directive, `https://auth.claude.com` must be added to that directive. A site whose policy has no `form-action` directive has nothing to add, but the rule about the status code still applies to its form.